The Claude Code Security Reviewer's README (anthropics/claude-code-security-review) compares the GitHub Action with traditional SAST, meaning static application security testing. Two of the benefits it claims are "Contextual Understanding" and "Lower False Positives". On the first, the README says the tool "Understands code semantics and intent, not just patterns". On the second, it says AI-powered analysis reduces noise by understanding when code is actually vulnerable. The action uses Opus 5.6 (`claude-opus-5-6`) by default.